# How to request an MCP server's tool list and parse the reply

These steps follow the Model Context Protocol (MCP) schema, version 2026-07-28, from the side of a client.

**1. Build the request.** A `ListToolsRequest`, which inherits from `PaginatedRequest`, needs `jsonrpc` set to `"2.0"`, an `id` (a `RequestId`), `method` set to `"tools/list"`, and `params` of type `PaginatedRequestParams`. All four are required, including `params`.

**2. Put the client metadata in `params._meta`.** The schema's example request places the protocol version, the client's name and version, and the client's capabilities there:

```json
{
  "jsonrpc": "2.0",
  "id": "list-tools-example",
  "method": "tools/list",
  "params": {
    "_meta": {
      "io.modelcontextprotocol/protocolVersion": "2026-07-28",
      "io.modelcontextprotocol/clientInfo": {
        "name": "ExampleClient",
        "version": "1.0.0"
      },
      "io.modelcontextprotocol/clientCapabilities": {}
    }
  }
}
```

**3. Unwrap the successful response.** It arrives as a `ListToolsResultResponse` holding `jsonrpc: "2.0"`, an `id`, and a `result` whose type is `ListToolsResult`.

**4. Read `resultType` before anything else.** This string names the type of the result, and the client uses it to decide how to parse the object. A server that implements 2026-07-28 MUST send it. Servers on earlier protocol versions do not include the field, and in that case the client MUST behave as though the value were `"complete"`. A parser should therefore fill in that default for an older server's result instead of rejecting it.

**5. Take the tools from `result.tools`,** an array of `Tool` objects.